An in-house lawyer at a logistics company has just settled a contract dispute and wonders whether the intake notes she wrote at the start, with their exposure estimate, should now be corrected to match the result. In the litigation-legal plugin of Anthropic's claude-for-legal repository, the matter-close skill answers no. The skill tells Claude to add a closing block at the end of the matter's file, `~/.claude/plugins/config/claude-for-legal/litigation-legal/matters/[slug]/matter.md`, where `[slug]` identifies the matter, and to leave the earlier sections unmodified.

The reason given is that those sections are "the historical intake." The closing entry in the matter's `history.md` compares the final cost with the intake exposure range recorded in `matter.md`, so her original estimate stays exactly as written, and the outcome is added below it.